A restaurant group's controller hears that QuickBooks Payroll is "not ready," yet he knows dozens of employees are loaded there. He wants to know whether data is missing or something is broken.

The payroll-prep skill in Anthropic's small-business plugin separates those cases. An empty payroll source is a data gap. A self-contradicting one is a tool defect, regardless of how much data the company has. Its example: `qbo_payroll_get_company_payroll_readiness` answers `has_employees: false` and `run_payroll_ready: false` while `qbo_payroll_get_employees` returns a `total_count` of 50 for the same company. Both cannot be true.

Claude then uses the employee list as the roster, because that call returned rows, and stages no run while readiness says not ready. It states both numbers to the owner in one line so the contradiction is on record. The outcome is a validated run sheet the owner keys into QuickBooks Payroll.